After turning off the OAuth `resource` parameter for a contracts MCP server, IT generalist Bence finds the server missing from Claude Desktop on 3P. To be thorough, he had filled in both a tenant ID and an issuer URL.

The doubling is the problem. With `oauth.omitResource` set, a `managedMcpServers` entry is not loaded unless it has:

- `clientId`
- a `scope` that contains an API scope
- exactly one of `tenantId`, a single `authorizationServer`, or `authorizationUrl` with `tokenUrl`

His Entra app is single-tenant, so he keeps `tenantId` and deletes `authorizationServer`. For Entra ID the scope is written in full:

```json
"oauth": {
  "mode": "byo",
  "clientId": "<client-id>",
  "tenantId": "<tenant-id>",
  "scope": "api://<app-id>/<scope>",
  "omitResource": true
}
```

The scope must name this server's app, because a scope for another app is accepted and yields a token meant for that app. The setting is only for providers that reject `resource`.